Allowing a host on one port only, as in `internal.corp.com:8443` or `*.corp.com:8443`, became possible for third-party (3P) Claude Desktop deployments in v1.26832.0 on 2026-08-06. The limit first reached the sandbox's web fetch; shell egress was waiting on an updated virtual machine image, and the Code tab read such an entry as the bare host on any port. Portless entries remain open to every port, while an invalid one is individually dropped and logged with a warning. The mechanism is the `:port` suffix in `coworkEgressAllowedHosts`, which v1.32352.0 (2026-08-17) extended to shell commands and package installs in Cowork sessions.